**My backup script calls the Plugins API content endpoint for every plugin version and saves each file under the name the server sends. Some files keep overwriting each other. Is that a bug?**

It's expected. On `GET /v1/organizations/plugins/{plugin_id}/versions/{version}/content` (Download Plugin Version Archive, part of the Plugins API for Claude Enterprise organizations), the response body is the archive itself, with `Content-Type: application/zip`. It arrives as an attachment, and the attachment's filename is derived from the Plugin's name. That filename is not unique, so two downloads can end up with the same one. Build your own filename from the two IDs in the request path instead: the `plugin_`-prefixed plugin ID and the `pluginver_`-prefixed version ID.